**New to managing Claude Desktop on 3P. A key I need isn't marked "MDM only" or "Admin Console only". Where am I allowed to put it?**

You have three options. For Claude Desktop on third-party (3P) deployments, a configuration key that carries neither label can be:

- set in an MDM (mobile device management) profile,
- set in the local configuration file, or
- returned from a bootstrap server, the HTTPS endpoint that supplies a per-user JSON config overlay.

A label appears only where a key differs from most keys, so the absence of both labels is the ordinary case. Whether the key also works from the Enterprise Admin Console is indicated separately, by the "Admin Console" badge.